A systems administrator at a fund manager receives daily requests from staff who want to add Claude plugins on their own machines. Letting each person do it would be less work today, but he suspects it will cause trouble later. Anthropic's Claude adoption roadmap for financial firms recommends provisioning plugins at the admin level rather than letting individuals install them ad hoc.

The tip appears in the scale phase, when plugins that worked in the pilot reach more teams through admin-managed plugin marketplaces. Anthropic gives three reasons. Admin-provisioned plugins provide consistency across teams, security controls from the first user, and a single place to push updates when a workflow improves. He declines the individual installs and publishes the approved plugins centrally, so that when one team improves a workflow he has one place from which to push the update.